**Can someone give me a quick curl command for pulling one plugin marketplace from the Claude API?**

Set `MARKETPLACE_ID` to the marketplace's `marketplace_`-prefixed ID and `ANTHROPIC_API_KEY` to your key, then run:

```bash
curl https://api.anthropic.com/v1/organizations/plugin_marketplaces/$MARKETPLACE_ID \
    -H 'anthropic-version: 2026-10-21' \
    -H "Authorization: Bearer $ANTHROPIC_API_KEY"
```

This calls the Get Plugin Marketplace endpoint. The key goes in a Bearer `Authorization` header and must be an Admin API key with `read:plugins` or `read:org_audit`, or a Compliance Access Key with `read:compliance_org_data` (accepted only while the Compliance API is enabled). The `anthropic-version` header is needed here because the command does not send the `anthropic-beta: ce-plugins-2026-09-01` header. It works for Claude Enterprise organizations only.